An application that checks only the status code can miss a safety block from Claude Fable 5, Fable 5.1, or Fable 5.2 on the Claude API. As long as the customer has not set up fallbacks (automatic switching to another Claude model, which the API leaves off by default), a blocked request still comes back with status 200. To detect the block, the application needs to read the stop reason included in that response.